As more employees write Claude skills (instructions for specific tasks), duplicates and weak entries can enter the library. Anthropic suggests three controls: give each department its own namespace, hold a curation review every quarter, and rely on champions, the power users who build for their teams. There is also the question of who may create and publish. For most teams the best balance lets anyone build a skill while requiring review before it reaches the org level, a posture known as guided creation.